`~/.local/bin/claude` is a symlink that the Claude Code installer manages. If it was previously replaced with a corporate launcher, restore the original in the same change that sets up `CLAUDE_CODE_PROCESS_WRAPPER`. A replaced symlink makes the first wrapped session start the background service through both launchers at once. It also puts the installation into an externally managed state: `/doctor` reports it, auto-update leaves the file in place, and cleanup of old versions stays disabled until the installer manages that path again.